**Does a model upgrade require new prompts?**

A team with working Claude Fable 5 prompts may wonder whether moving up a version means rewriting them. The prompts should carry over unchanged. What may call for a targeted edit is an observed symptom: little text between tool calls, a single tool call per turn in an agent loop, chat replies with less structure than the content needs, or latency and cost higher than the task warrants. Each of these corresponds to a known behavioral difference in Claude Fable 5.1.